**Writing tests for a PHP wrapper around the Claude API. I need the exact exception class per status code, please.**

Anthropic's PHP SDK keeps its status classes in the `Anthropic\Core\Exceptions` namespace:

- 400: `BadRequestException`
- 401: `AuthenticationException`
- 403: `PermissionDeniedException`
- 404: `NotFoundException`
- 409: `ConflictException`
- 413: `ContentTooLargeException`
- 422: `UnprocessableEntityException`
- 429: `RateLimitException`
- 504: `GatewayTimeoutException`
- 529: `OverloadedException`
- Every 5xx, such as 500, 504, and 529: `InternalServerException`

Watch the namespace when you test error codes, the values that name one specific cause. Each has its own class, and the spend-cap class is `Anthropic\EnforcedSpendLimitReachedException`, outside `Anthropic\Core\Exceptions`. Since a class also catches its subclasses, a test that expects `RateLimitException` will accept the spend-cap exception too.